A recruiting platform is porting its Claude integration from Ruby to C#. It needs separate handlers for `402` and `403` refusals when customers pay for their own usage, and the Ruby names don't carry over.

For linked billing on Claude Platform OAuth (in beta), the Anthropic SDK has an error class for each status, except in Go:

| Language | `402` | `403` |
| --- | --- | --- |
| Default name | `PaymentRequiredError` | `PermissionDeniedError` |
| Ruby | `Anthropic::Errors::PaymentRequiredError` | `Anthropic::Errors::PermissionDeniedError` |
| Java, PHP | `PaymentRequiredException` | `PermissionDeniedException` |
| C# | `AnthropicPaymentRequiredException` | `AnthropicForbiddenException` |
| Go | `*anthropic.Error` | `*anthropic.Error` |

The C# port catches `AnthropicPaymentRequiredException` for `402` and `AnthropicForbiddenException` for `403`; the latter says "Forbidden" where Ruby says "PermissionDenied." Each class covers every error with its status, so the handler reads `ErrorCode` to learn which refusal occurred.